**Who decides whether my agent's built-in tools run in AWS or on a box in my office? Is that fixed per agent? This is Claude Managed Agents through Amazon Bedrock.**

You decide it per session. When you create a session in Claude Managed Agents on Amazon Bedrock (beta), its `environment_id` takes the Amazon Resource Name (ARN) of the sandbox where the tools run.

To run them in your AWS account, pass the ARN of your Amazon Bedrock AgentCore Runtime, or the ARN of one of its endpoints. AgentCore Runtime gives each session its own container. To run them on your own machine, pass your Amazon Bedrock project's self-hosted environment ARN.

There is no environments API on Bedrock, so the ARN itself is the environment ID.